"How am I supposed to trust something I can't audit?" A managing director asked this during a round of conversations with 147 financial firms, among them investment banks, hedge funds and private equity. At nearly every firm the message was that people wanted AI for research and did not trust what it produced. The two people listening had years of experience at Palantir, where they built data systems for financial, energy and defense firms. They were John McRaven and Vinoo Ganesh, who went on to found Kepler.